Omar keeps the books for a brokerage. A newly hired agent needs a pay arrangement attached to her account, and Omar likes to leave notes on deals so colleagues can see why something was held up. He checks what a Claude plugin might offer for both jobs.

BoldTrail BackOffice, listed as a plugin in the Claude marketplace, shows two commission tools: `apply_commission_plan` and `assign_commission_plan_to_user`. The second name fits Omar's new hire, since it refers to assigning a plan to a user. Keeping commissions moving is one of the uses that the plugin's listing names.

For notes, the plugin lists two comment tools. One is `add_transaction_comment`, whose name refers to a transaction, and the other is `add_transaction_task_comment`, whose name refers to a task on a transaction.